Players of a trivia app notice a lag before each one-line hint. The developer traces it to a small helper function that Claude calls to trim whitespace and title-case the category name, work that finishes almost instantly.

The delay comes from the call itself. On the Claude API, every tool call costs at least one extra round trip. With a client tool, meaning one the application runs, Claude responds with `stop_reason: "tool_use"`, the app executes the function, and a second request carries the `tool_result` back before Claude can continue. On a lightweight task that overhead can exceed the work being done. The fix here is to drop the tool, format the category name in ordinary application code, and ask Claude only for the hint. Tools remain the right fit for side effects, fresh or external data, guaranteed-shape output and calls into existing systems.